**Code review: a PHP product-description generator and its follow-up list**

The change adds a call to Claude Opus 4.8 through Claude in Amazon Bedrock, the `bedrock-mantle` endpoint, using the PHP SDK:

```php
use Anthropic\Bedrock\MantleClient;

$client = new MantleClient(awsRegion: 'us-east-1');

$message = $client->messages->create(
    model: 'anthropic.claude-opus-4-8',
    maxTokens: 1024,
    messages: [
        ['role' => 'user', 'content' => 'Describe a steel water bottle.'],
    ],
);
```

The call itself is approved: it is a Messages API request, which this endpoint serves at `/anthropic/v1/messages`. My comments concern the author's planned follow-ups.

*Cache the shared style guide.* Go ahead, since prompt caching is supported on `bedrock-mantle`.

*Return fields in a fixed shape.* Structured outputs are supported as well, along with thinking, citations and tool use.

*Point Claude at product photos by URL.* This is blocked. URL sources for images and documents are unavailable here, and the Files API is too.

*Let Claude look up competitor listings.* Web search and web fetch are server-side tools, and `bedrock-mantle` has none of that group, which also includes code execution and advisor. Agent Skills, the MCP connector and programmatic tool calling are absent as well.

*Process the whole catalog as a batch, and list models at startup.* Neither works, because the Message Batches and Models endpoints are missing, as are Admin, Compliance, and Usage and Cost.

For any later idea, find the feature in the Features overview and read the Availability part of its page, where this endpoint appears under the name Amazon Bedrock.